An operations administrator, Rosa, lets an agent tidy up directories on a shared file server. Reading the logs afterward shows her what it ran, but by then the command has already happened. She wants her own code to look at each action first, change it when needed and refuse some outright.

Hooks in the Claude Agent SDK are the feature for this. In the agent loop, Claude requests a tool call and the SDK executes it, then feeds the result back to Claude without handing control to the application. Hooks let a developer step in at that point to intercept, modify or block tool calls before they run. In her TypeScript or Python agent, Rosa can use a hook to examine a requested `Bash` call, alter it or stop it from executing.